**Troubleshooting the Microsoft 365 connector for Claude: permission problems**

**Claude returns "Failed to call tool."** This is the error that appears when Claude tries to reach a resource with a Microsoft Graph permission that has been revoked. To check, a Microsoft Entra admin signs in at entra.microsoft.com, selects "Enterprise Applications," removes the application type filter beside the search box, and opens "M365 MCP Server for Claude" > Permissions > Admin consent. If the revocation was deliberate, members can switch off the affected tools in their own Microsoft 365 settings so that Claude doesn't try them.

**A permission was revoked, yet access remains.** Revoking ("…" button > "Revoke permission" > "Yes, revoke") removes one permission from the Microsoft Graph list, but some Graph permissions overlap. Files.Read.All, for instance, also covers files stored in SharePoint.

**A revoked permission is needed again.** Repeat the manual admin consent by visiting this URL with your tenant ID, once for each app ID:

```
https://login.microsoftonline.com/{your-tenant-id}/adminconsent?client_id=<appId>
```

The client's ID is `08ad6f98-a4f8-4635-bb8d-f1a3044760f0` and the server's is `07c030f6-5743-41b7-ba00-0a6e85f37c17`. Consent brings back everything the connector requests, write permissions included, so revoke once more whatever should stay removed.

**Write tools don't activate.** Write tools, which let Claude do things such as send email or Teams messages, rely on additional Graph scopes. A tenant that consented before write tools or the Teams write tools launched needs a Global Administrator to review and approve the updated permission set in the Enterprise Applications consent flow. The tools must also be enabled for the Claude organization.